Retrying has become a habit at a language-learning startup: the nightly infrastructure job is red, someone reruns it, and it goes red again. Nobody has touched the code for the tutors' Slack workspace in weeks. The only recent event is that an organization owner changed which pool the workspace uses.

Reruns cannot succeed here. Once an owner moves a Claude Tag channel or workspace onto a restricted runner pool, each Terraform apply fails until the `environment_id` setting names that pool. The old configuration would change or clear the stored ID, which produces `runner_pool_restricted`.

To recover, read the workspace through the `anthropic_beta_claude_tag_slack_workspace` data source and copy the `ccpool_` ID found in `settings.environment_id`. Set it as `environment_id` on the workspace resource, then apply. A channel is repaired the same way with its own data source. The Claude Tag API is a beta for Claude Enterprise organizations.